During an audit of Claude API code for aging Opus models, three versions need action. References to Claude Opus 4 (4.0) and Claude Opus 4.1 point at retired models that are no longer available. References to `claude-opus-4-5`, Claude Opus 4.5, point at a deprecated model with a retirement date of 2027-01-22 on the Claude API. Although their statuses differ, all three share one suggested destination: Claude Opus 5.6, with the model ID `claude-opus-5-6`.